The HighQ plugin for Claude, a read-only connection to the matters a team manages in HighQ, includes five tools for HighQ sites and users among the 18 on its Claude marketplace listing. They are `get_site`, `list_sites`, `list_sitepurposes`, `list_site_users` and `list_users`. The name `list_sitepurposes` is written with no underscore between "site" and "purposes".